A freelance developer named Hana juggles a client's storefront and wonders whether she has to paste her project notes into each new session by hand, or whether the assistant can simply have them from the first message.

With Claude Code, the notes go into a special configuration file called CLAUDE.md. It gives Claude persistent, project-specific context, such as the project's structure, its coding standards and the workflows the developer prefers. According to Anthropic's November 2025 guide to these files, the contents of CLAUDE.md become part of Claude's system prompt. Every conversation therefore starts with that context already loaded, which removes the need to explain basic project information repeatedly.

Hana doesn't have to paste anything. She keeps a CLAUDE.md in the storefront's repository, and Claude Code incorporates it automatically into each conversation she starts there.